"Turn off" in the share dialog of a Claude chat on claude.ai stops sharing the chat entirely, and the link stops working for everyone right away. Removing just one person is a different action: click "Share" on the chat, find the person under People with access and remove them. If "Share" isn't visible, the arrow next to the chat's title offers "Share session" or "Share chat." Deleting the chat also ends sharing, because the shared snapshot is removed and its link stops working.